The Craft.io MCP server gives Claude tools for customer feedback held in Craft.io, a product management platform. MCP stands for Model Context Protocol. The feedback tools on the Claude marketplace listing include:

```
create_feedback
get_feedback_item
list_feedback_items
add_feedback_comment
bulk_update_feedback_items
bulk_manage_feedback_connections
```

The last two of these six names begin with `bulk_`.